**Q: No reading data on my class yet. How does the `k12-lesson-differentiation` skill decide what my below-level students need?**

It falls back on a likely profile for the grade. Anthropic's `k12-lesson-differentiation` skill, in its English language arts reference, tells Claude that when no diagnostic data is available (no oral reading fluency (ORF) scores, running records, phonics screener results or exit ticket data), it should design for the most likely below-level profile by grade band. There are three profiles. For K–2, phonics or decoding gaps are possible. For 3–5, the default is a fluency ceiling. For 6–8 and 9–12, which share one profile, the default is gaps in vocabulary and background knowledge.